Claude Cowork, in the Launch stage advice of Anthropic's Founder's Playbook, categorizes the founder's operational audit, an inventory of recurring tasks, decisions and workflows that depend on the founder. The playbook recommends three categories. The first is what can be automated entirely. The second is what needs a human but not necessarily the founder. The third is what genuinely requires founder judgment. The Launch stage is the phase after the MVP, when operations are meant to run without founder bottlenecks.